# How to block force pushes from a Claude Code mod

A Claude Code mod can refuse a shell command with a JavaScript hook on `tool.call`, the event that fires just before a tool runs.

**1. Match every shell tool.** The second argument to `on` is the matcher, a filter that limits which events the hook handles. Claude can run shell commands through either the Bash tool or the Monitor tool, so name both. If anyone will run the mod on Windows, or with the PowerShell tool turned on, add `'PowerShell'` to the array.

**2. Test the command and refuse it.**

```javascript
on('tool.call', { tool: ['Bash', 'Monitor'] }, async ($, e, next) => {
  if (/git push .*--force/.test(e.command ?? '')) {
    return { deny: 'Force pushes are not allowed in this repository. Push to a new branch instead.' }
  }
  return next(e)
})
```

`e` is the event and `next` passes it on. The `?? ''` fallback handles a Monitor call that watches a WebSocket, which has no `e.command`.

**3. Word the refusal as an instruction.** Returning `{ deny: '...' }` without calling `next` stops the command, and the user sees no permission prompt. Claude reads the `deny` text, so the message should tell it what to do instead, as "Push to a new branch instead" does.

**4. Know what the pattern misses.** It catches `git push --force` but not other spellings such as `git push -f`.

**5. Decide what a failure means.** When the hook throws or times out, Claude Code skips it, and the command proceeds as if the mod weren't there. To have it refused in that case, chain a `.catch` handler onto the registration that `on` returns. A `catch` block inside the hook is a different thing from that handler.